**Q: IT says that we reach Claude Code through our company's own gateway. Do I have to find a URL and type it in somewhere?**

No, the URL is your admin's job. When an organization runs a self-hosted Claude apps gateway, the admin pre-configures the gateway URL. In Claude Code, the `/login` command then opens directly on the **Cloud gateway** screen, and you sign in there with your corporate SSO (single sign-on).

This flow applies only if your organization runs such a gateway. The gateway is one of several account types that Claude Code accepts, alongside Claude subscriptions, Claude Console, and enterprise cloud providers.